"Processor" describes Anthropic's role for data in Claude for Work, the accounts on the Team and Enterprise plans. As Processor, Anthropic handles the data submitted by a customer's Users on behalf of that customer. The role has two limits: Anthropic processes the data only as the customer instructs, and it does so in order to provide the Claude service. The customer that gives those instructions is the "Controller" under Anthropic's Commercial Terms of Service.